**`/mnt/session/uploads` and `/mnt/session/outputs/` compared**

`/mnt/session/uploads` and `/mnt/session/outputs/` are the two file paths that link a Managed Agents session's sandbox to the Files API. The first holds Files API uploads that were mounted as session resources, and those files are read-only. The second is for files the agent writes, which can then be downloaded with the Files API.